**A worked example: buying headphones with Paybooc added to Claude**

Suppose a shopper has added Paybooc to Claude from its page in the Claude marketplace on claude.com. Paybooc is the plugin that offers Paybooc Shopping Rewards links and reward rates for partner online stores. The shopper wants a particular pair of headphones and has already seen a store discount on them.

1. The shopper names the headphones. Nothing further is required, because a product name is all that Paybooc needs.
2. The plugin's only tool is `paybooc_search_shopping_cashback`, so that is the tool available for the request.
3. According to the listing, Paybooc responds by suggesting Shopping Rewards links to partner online stores, in addition to any discounts on display. Alongside the links come each store's reward rate and a QR code for PC. The listing adds that these links can be created by this tool alone.
4. The shopper wonders whether the reward replaces the store discount. The listing says that it does not: rewards stack with store discounts, and also with coupons and card discounts, for extra savings. Partner terms still govern eligibility and payout.
5. Buying the headphones happens outside Paybooc, since the plugin neither sells products nor processes payments. It does not look up the price of the headphones either.

Had the shopper asked about a gift card or precious metals instead, the example would end at the first step. Paybooc is not used for cash-equivalent items of that kind.